`_template/README.md` is the model that an entry's README has to follow in anthropics/claude-code-playground, the repository where Anthropic DevRel shares Claude Code setups, skills and demos. The requirement comes from the pre-flight checklist in the repository's pull request template, and the same checkbox adds that the pre-flight scan must pass. It appears in `.github/pull_request_template.md` as:

```markdown
- [ ] Entry README follows `_template/README.md` and the pre-flight scan passes
```